A web developer extending the Claude for Manufacturing plugin needs to mark up a suggested fix that is still waiting for a person's approval. The plugin's house style, `shared/artifact-style.md`, supplies the proposal block for this. It is a `<div class="panel proposal">` holding a `status status--warn` pill (a small uppercase stamp) reading "Awaiting approval", an `<h3>` naming the fix, and a paragraph explaining it. The guide's illustrative example:

```html
<div class="panel proposal">
  <span class="status status--warn">Awaiting approval</span>
  <h3>Strip revision suffix</h3>
  <p>37 records match if the <code>Rev 2</code> suffix is stripped from the
     quality export's part numbers. Revision data exists on that side only and
     would be preserved in a separate column.</p>
</div>
```

The example proposes stripping a revision suffix from part numbers while keeping the revision data in a separate column. The developer substitutes her own heading and explanation.